**A host unblocked for the session but still blocked for one helper**

Removing `example.org` from the session's block list reaches every thread of a Claude Managed Agents (beta) multiagent session at that thread's next turn. A helper that blocks `example.org` in its own definition still cannot fetch it afterward. Updating an idle session's tools leaves alone the own `allowed_domains` and `blocked_domains` of agents in the `predefined_agents` list of `subagents`; for `web_search` and `web_fetch`, those stay in the state they had at session creation.